**I figured an environment's packages would be one flat list of names. How do I tell the Python ones from the Node ones?**

They are already grouped by package manager. The example response for the Claude API's beta List Environments method (`GET /v1/environments`) shows `config.packages` as an object with `"type": "packages"` and a separate array for each of `apt`, `cargo`, `gem`, `go`, `npm` and `pip`:

```json
"packages": {
  "apt": [],
  "cargo": [],
  "gem": [],
  "go": [],
  "npm": [],
  "pip": [
    "pandas",
    "numpy"
  ],
  "type": "packages"
}
```

That example environment, named `python-data-analysis`, lists `pandas` and `numpy` under `pip` and leaves the other five arrays empty. If you loop over the keys, skip `type`, which is a string.